Slower responses and higher token costs are what Anthropic says long Claude Code sessions produce, since files read and tangents explored all remain in the context window. In Anthropic's example, a developer building a feature in a large TypeScript monorepo keeps meeting side tasks, like tracing how an existing service handles auth, that don't need the full project context. The feature for moving such work elsewhere is the subagent, a separate Claude instance that does the task and returns only the result.